After working through a course exercise, Daniel, a junior developer, proposes copying its layout for his employer's next product: one repository holding both halves of a Model Context Protocol (MCP) setup. His tech lead asks whether that layout is how production projects are normally organized.

It is not the typical pattern. The exercise is the CLI chatbot project in the Claude Academy course "Claude with Amazon Bedrock". It implements both an MCP client and an MCP server in a single codebase purely for educational purposes, so that learners can see how clients and servers interact.

Real-world projects typically implement just one of the two. Daniel's team would build an MCP server if it wants to distribute a service to other developers, or an MCP client if it wants to connect to existing third-party MCP servers.